**Does a refused save half-apply? And will I find it in the Activity Feed?**

*I picked a new value for an attestation on the Security posture page in claude.ai, and the page rejected it with a message about the comment. I want to know what state things are in.*

Nothing changed. When the page refuses a save because a comment is hidden from your organization, or because a comment could not be loaded, the attestation stays exactly as it was before your attempt. The new value you picked was not applied.

You will not find the attempt in the Activity Feed either. No activity is recorded there for a save refused with either of these two messages.